**An alert reaches the task, but nothing gets investigated**

An on-call engineer, Dmitri, wired his monitoring tool to start a cloud Claude Code run whenever an alarm goes off. The runs start and the alarm details are being sent, yet each run performs its generic health check and leaves the alarm alone.

The cause is the saved prompt. With a Claude Code cloud scheduled task (formerly a routine, in research preview), text sent in the `text` field of the `/fire` endpoint arrives inside a `<routine-fire-payload>` block labeled as untrusted data. The task's prompt must opt in to acting on it. Without an explicit reference to the payload, the task treats the text as inert context.

Dmitri edits the task at claude.ai/code/routines and writes a line like this into its prompt:

```text
Investigate the alert described in the routine-fire-payload block
```

Text supplied through **Run now** in the web UI needs the same opt-in.